**Case study: a vocabulary coach built as a Claude artifact**

A language tutor tells Claude in a chat, "Make a practice app that quizzes learners on Spanish verbs and explains their mistakes." Claude writes the code for an artifact that calls Claude directly, so the explanations adapt to whatever a learner types. The app runs on Anthropic's infrastructure, and the tutor never creates an API key.

The first time the artifact wants to use Claude, it asks the tutor for permission, as new artifacts do. An older quiz that the tutor made in a chat before September 16, 2026 is a legacy artifact and works differently. Its ability to call Claude can be switched off with the AI-powered artifacts setting in Settings > Capabilities, labeled "Artifacts that use Claude" in the updated Settings layout.

During testing, the app generates an error. The tutor clicks "Try fixing with Claude" near the error message, which places the error details in a new message, and then sends that message. Claude diagnoses the issue and suggests a fix. Success at this step isn't guaranteed, and some errors call for further troubleshooting.

Once the app is shared, learners sign in with their Claude accounts and each works with their own instance. Their activity counts against their own plan limits, not the tutor's, so the tutor pays nothing whether 10 people or 10,000 practice. If the tutor worked in an organization on a Team or Enterprise plan, colleagues there could likewise use the shared artifact without adding cost for the tutor.